`anthropic.BetaSessionResourceListParams{}` is the final argument of `client.Beta.Sessions.Resources.List` in the Anthropic Go SDK, and it can be passed empty. The call reports what is attached to a Claude Managed Agents session (beta), identified by the session ID in the second argument. Results arrive in the `Data` slice, where every entry carries an `ID` and a `Type`.

```go
listed, err := client.Beta.Sessions.Resources.List(ctx, session.ID, anthropic.BetaSessionResourceListParams{})
if err != nil {
    panic(err)
}
for _, entry := range listed.Data {
    fmt.Println(entry.ID, entry.Type)
}
```